**Q: Can I name a Claude API tool `orders.lookup by id`? I also remember names being capped at 64 characters.**

That name won't work, and the cap you remember is too low. The `name` of a user-defined tool in the Claude API has to match this regular expression:

```text
^[a-zA-Z0-9_-]{1,128}$
```

In words, a name is between 1 and 128 characters long and contains only letters a to z in either case, digits, underscores and hyphens. Your candidate fails twice, since both the dot and the spaces fall outside that set. Something like `orders_lookup_by_id` or `orders-lookup-by-id` matches the pattern.